A setting meant for the built-in toolset as a whole, rather than for one tool, is written once in Claude Managed Agents. Whether tools start out enabled is such a setting, and so is the permission policy (with `auto`, calls can pause until someone approves them). When creating an agent under the beta header `managed-agents-2026-04-01`, these shared values go in the `default_config` object of the `agent_toolset_20260401` entry in `tools`.

```json
{
  "type": "agent_toolset_20260401",
  "default_config": { "enabled": true, "permission_policy": { "type": "auto" } },
  "configs": [
    { "name": "web_fetch", "enabled": false },
    { "name": "web_search", "enabled": false }
  ]
}
```